Every failed removal gets the same treatment in a florist-delivery network's admin script: it prints "Ask Anthropic." One failure waits a week in a queue, although the team could have fixed it alone.

The script was deleting an External Storage through the Admin API. That is Anthropic's record of a Google Cloud Storage bucket used for customer-owned storage, a feature of Enterprise Frontier Safeguards (beta). A failed delete explains itself in `error.details.error_code`, and this one held `external_storage_in_workspace_policy`. The code means that the organization's policy lists the bucket. Someone must open the Claude Console and remove the bucket from that policy, and the script can then send the delete again.

The "Ask Anthropic" message suits a different code, `external_storage_in_use`. That one means a workspace has used the bucket, and it does call for the Anthropic account team.